**A turn that switches from a synthetic message to a regular one**

Some Claude Code turns begin by answering one of your messages and finish by answering another. In the TypeScript Agent SDK this happens when you open the turn with a synthetic message, flagged `isSynthetic: true`, and Claude Code later picks up a regular, unflagged message of yours between tool calls. Until the pickup the synthetic message is the one being answered; afterward it is the regular one. The identifier reporting this is `user_message_uuid`. Before Agent SDK v0.3.265, synthetic turns carried no echo at all.